`"us"` is the value in effect for at-rest storage and endpoint processing whenever a Claude Managed Agents session runs on Claude Platform on AWS. Nobody on the team has to select it, and nobody can change it. The setting it belongs to is workspace geo, which Claude Platform on AWS doesn't make configurable. The outcome matches what a first-party Claude API workspace gets today, because no other workspace geo is currently available.